At 150,000 input tokens, a Claude Messages API request starts summarizing its older context, provided that the request has opted in to threshold compaction and kept the default threshold. The opt-in for this beta feature is an entry in the `context_management.edits` list whose type is `compact_20260112`. A Python example:

```python
response = client.beta.messages.create(
    betas=["compact-2026-01-12"],
    model="claude-opus-5-6",
    max_tokens=16000,
    messages=messages,
    context_management={"edits": [{"type": "compact_20260112"}]},
)
```